Before launch, the founder of a beekeeping advice app asks what it will cost to have answers point back to passages in the club's handbook. The developer expects longer replies and therefore a much larger output count.

Citations in the Claude API affect the two sides of usage differently. Input tokens go up slightly when citations are enabled, for two reasons: additions to the system prompt, and the chunking of documents into citable pieces. On the output side, the feature is very efficient, and the `cited_text` field that contains the quoted passage doesn't count toward output tokens.

The estimate should therefore allow for a small input increase on requests where the handbook's `document` block has `"citations": {"enabled": True}` (Python SDK), rather than a surge in output. Token counting works with citations, so the developer can use it on these requests.